**Features not yet active right after approval**

A platform marks a customer for Enterprise Frontier Safeguards (EFS), Anthropic approves, and a retrieval of the Claude Platform user profile a moment later shows a feature that isn't `active` yet. A short lag of this kind fits the expected timing: the switch to `active` for all four features typically completes in seconds but can take a few minutes. Retrieving the profile again with `GET /v1/user_profiles/{id}` shows the current values in `programs.efs.features`.